**The model needs today's time, and the prompt must not change**

Bruno runs a scheduling assistant for a bicycle workshop. Claude has to know when each session started, so he stamps the time into the system prompt. Every Claude API call now processes his long shop handbook afresh.

The fix for prompt caching, which reuses an unchanged prefix, is to keep the static prefix byte-stable and push volatile content below the breakpoint, the marker that ends the cached part. In the Python SDK:

```python
r = client.messages.create(
    model=MODEL,
    max_tokens=512,
    tools=TOOLS,
    system=[{"type": "text", "text": SYSTEM_PROMPT, "cache_control": {"type": "ephemeral"}}],
    messages=[{
        "role": "user",
        "content": f"[session_started={datetime.now().isoformat()}]\n{question}",
    }],
)
```

The explicit `cache_control` marker sits on the frozen handbook in `SYSTEM_PROMPT`, and the timestamp travels in the user turn. Claude receives the same information, while the static text is no longer reprocessed at full price. The Claude Cookbook's August 9, 2026 demo on Opus came out 44% cheaper over two calls than the stamped version.